**`environment.*` webhook event types (Claude API beta)**

The `environment` prefix covers four event types in the Claude API beta webhooks: `environment.created`, `environment.updated`, `environment.archived` and `environment.deleted`. Whichever of them appears in `data.type`, the same data object holds `environment_id`, a string with the ID of the environment that triggered the event, plus `organization_id`, `workspace_id` and the deprecated `id`.